While writing a typed client for her consultancy's tooling, developer Amara Nwosu reaches the part that tests a collection of add-ons before use. She wants her type names for problems and cautions to match the official ones, and two of them look almost identical.

The Claude API's Plugin Marketplaces reference defines three object types for marketplace validation, the check of whether a plugin marketplace (where Plugins live) would synchronize into claude.ai:

```
PluginMarketplaceValidationPluginErrorObject
PluginMarketplaceValidationPluginWarning
PluginMarketplaceValidationPluginWarnings
```

One name refers to an error and two refer to warnings. The pair that confused Amara differ only in the final letter: `PluginMarketplaceValidationPluginWarning` is singular, `PluginMarketplaceValidationPluginWarnings` is plural, and each is defined as its own object. The error type alone ends in `Object`. She declares three separate types under these exact names.